**How do I fix Metro not finding `@zoom/react-native-videosdk`?**

Pin and install a published version of the package, then reinstall node modules and restart Metro, React Native's JavaScript bundler. That is the fix in the React Native Video SDK troubleshooting guide of the Zoom plugin for Claude, found in the repository anthropics/knowledge-work-plugins. The guide's example of a pinned version is:

```
@zoom/react-native-videosdk@2.4.5
```

Version 2.4.5 is offered as an example. The published package replaces what the guide names as the root cause: a dependency that points to a relative local link (`../`) and does not resolve once the project has been copied to a different layout. The error shows up as a red screen in `src/App.tsx` or the startup bundle.